**Won't a Compliance API activity that gets indexed late simply turn up in my next polling window?**

No, and this catches people whose windows tile cleanly. On Anthropic's Activity Feed, a window is bounded by `created_at.gte` and `created_at.lt`. An activity that indexes after its window has closed never appears in a later window, because the later lower bound has already moved past it.

Protect against that with one of two approaches. Widen each new window so that it overlaps the previous one by a few minutes, or run a periodic reconciliation pass that re-queries an older window. Both re-read activities you already have, so in either case deduplicate on the activity `id`.